**I'm setting up a self-hosted sandbox environment for my Claude sessions, and I assume step one is writing my own loop that hits the work polling endpoint. Any tips before I start?**

You can skip that step. Anthropic's SDKs and CLI ship with a pre-built environment worker, and that worker calls the Claude API's environment work endpoints for you while it orchestrates sessions in self-hosted sandbox environments. Poll for Work (`GET /v1/environments/{environment_id}/work/poll`, in beta) is one of the endpoints it invokes automatically.

These endpoints are listed in the Claude API reference purely for reference purposes, and developers have no need to invoke them directly. Run the provided worker and let it handle the polling.